# Troubleshooting: Update Bundle Domain in Claude Tag returns an error

**Applies to:** the Claude API's beta Update Bundle Domain endpoint, which edits a Bundle Domain. A Bundle Domain is a Bundle's network rule that allows or blocks requests in the sessions able to use the Bundle.

**Where to look.** The endpoint's own error codes appear in the response body at `error.details.error_code`. The general HTTP errors that any method can return are possible too.

**Status 400** can carry one of these codes:

- `bundle_attachment_not_supported`
- `bundle_on_call`
- `cmek_not_ruled_out`
- `cmek_operation_unsupported`
- `credential_host_restricted`
- `domain_limit_exceeded`
- `domain_read_only`

**Status 403** can carry one of these:

- `api_key_scope_missing`
- `claude_tag_writes_not_enabled`
- `compliance_configuration_restricted`
- `organization_level_scoped_api_key_required`
- `remote_sessions_not_enabled`

**Status 409** can carry `domain_already_exists` or `slack_channel_set_up_settings_conflict`.

**Check the request body against the endpoint's rules.** While investigating, confirm the following points:

1. If you changed `action`, whether to `{"type": "allow"}` to let requests through or to `{"type": "block"}` to refuse them, the body must also contain `ports`, `methods`, and `path_patterns`.
2. If the rule is an allow rule, `match.ports` must not be null.
3. If `match.hosts` contains `*`, it must be the only entry, and the rule must not be a block rule.

Several codes share each status, so record the value of `error.details.error_code` together with the HTTP status.